**Reading an agent's sessions page by page in Python**

A Python program that needs an agent's sessions from the Claude Managed Agents beta can read them in two ways. If it only moves forward, it iterates over the page object itself. If it wants explicit control, it passes `next_page` as the `page` argument of another call and takes each page's sessions from `.data`. Both approaches start from `client.beta.sessions.list`.

```python
first_page = client.beta.sessions.list(limit=1, agent_id=agent.id)

# Explicit cursor
second_page = client.beta.sessions.list(
    limit=1, agent_id=agent.id, page=first_page.next_page
)
print(second_page.data)

# Forward-only iteration
for listed_session in first_page:
    print(listed_session.id)
```